**Seeing where Claude spend concentrates**

*Finance wants to know where our Claude money piles up. Does the smart report on Claude Enterprise only give averages?*

It gives more than averages. The "Most expensive sessions" section of a smart report lists where spend concentrates, which is the view your finance team is asking for. Averages live elsewhere in the report: "Cost per session by type of output" shows the mean spend per session for each kind of output. Two things to keep in mind when you pass the numbers along are that smart reports state costs at list price, and that Claude builds them from a sample of transcripts in the scope you chose, covering up to the last 28 days.